Before a long annual meeting, an estate-focused advisor names two subjects she wants researched. The client's recent emails raise two more, and she wonders which will make it into the prep.

Under the `/pre-meeting` skill in Anthropic's Claude for Financial Advisors plugin, up to three topics per run are searched on the connected research platform without asking. A topic is a market, economic, sector, portfolio-construction or planning subject the meeting will turn on. Advisor-named topics go first, so her two are dispatched. Remaining slots go to topics named in meeting notes, CRM notes or correspondence, never ones worked out from a figure, so one email topic fills the third slot. The fourth is offered in the close, and a yes folds it into the file already written. With no topic at all, the research source is not read and does not appear.